**Keeping the customer informed and in control during co-browsing**

A customer who shares a browser view with a support agent should agree to it explicitly before anything begins and should be able to stop the session whenever they choose. That customer should also know what the agent can see, and the page should carry a banner reading "Agent is viewing your screen". These four recommendations for Zoom Cobrowse support sessions come from the Zoom plugin's co-browsing guide, which groups them under "Clear Privacy Disclosure" and "Customer Consent".